An escape-room designer has an assistant ready to generate puzzle codes. Her draft follows a familiar habit: submit the request first, then start listening for whatever comes back.

Claude Managed Agents (beta) uses a different order. Open the session's stream, send the user event, then read events as they arrive. Events are the messages exchanged between the application and the agent, and a session is the running agent instance. In the Python SDK, with `client = Anthropic()` and an existing `session`:

```python
with client.beta.sessions.events.stream(session.id) as stream:
    client.beta.sessions.events.send(
        session.id,
        events=[
            {
                "type": "user.message",
                "content": [
                    {
                        "type": "text",
                        "text": "Write a script that makes ten 4-digit lock codes and saves them to codes.txt",
                    },
                ],
            },
        ],
    )

    for event in stream:
        print(event.type)
        if event.type == "session.status_idle":
            break
```

The `send` call sits inside the `with` block, after the stream opens. The loop stops at `session.status_idle`, which the agent emits when it has nothing more to do.